Creating a new virtual card from Claude, whether Merchant-Locked or Single-Use, is possible through a plugin in the Claude marketplace. Those are the two card types that its listing names. The same plugin also lets its users manage card settings in bulk from within Claude. That plugin is Privacy.com.